**We want one skill that works in Claude Code and can also be uploaded to claude.ai. Do we have to maintain two versions of the frontmatter?**

No. Write the `SKILL.md` frontmatter with only the six fields from the Agent Skills spec: `name`, `description`, `license`, `compatibility`, `metadata` and `allowed-tools`. Claude Code accepts all six, so the skill loads there unchanged. The same restriction avoids the unexpected-key error that claude.ai uploads, the Skills API and `package_skill.py` packaging raise for any other field.

Staying within six fields settles that one error only. The Agent Skills spec at agentskills.io and the Skills API requirements define everything else those paths validate, so check your skill against them as well. Claude Code-only body features, such as dynamic context injection, also won't function in claude.ai chat or through the API.